**Chat and Cowork unified: the December 8, 2026 change for custom roles**

Chat and Cowork unified is the Enterprise admin setting for the new unified Claude experience, which merges chat and Cowork. On December 8, 2026, it turns on for every custom role that has both Chat and code execution selected, provided the organization is still on by default. That includes roles where an admin had switched it off. Admins can switch it off again role by role afterward. Organizations where an admin has turned the organization-level setting on or off are not affected by this change.